The `search` skill in Anthropic's enterprise-search plugin directs Claude to write a targeted sub-query for each available source, using the native search syntax of that tool. The user's filters are translated along the way. In chat, `from:` maps to the sender, `in:` maps to a channel or room, and dates map to time-range filters. In email, `from:` maps to the sender, dates map to time-range filters, and `type:` maps to attachment filters or subject-line searches as appropriate.